**Pre-launch checklist for a recurring Claude Managed Agents job**

Use this list before shipping an agent that runs on a timetable with Claude Managed Agents, Anthropic's pre-built agent harness.

**Scheduling.** Recurring agent runs are supported through scheduled deployments, which trigger on a cron schedule.

**Release status.** The product is in beta. Its beta header value is `managed-agents-2026-04-01`, which the SDK and the `ant` CLI send for you.

**Platform.** Confirm that you are on one of four platforms, each at beta status: the Claude API, Amazon Bedrock, Claude Platform on AWS, or Claude Models on Google Cloud (Anthropic managed). The last three differ from the Claude API in some features and in session behavior, so check the differences for the features your job depends on.

**Model.** The agent's model must be one that Managed Agents supports. The identifiers are:

- `claude-fable-5-2`, `claude-mythos-5-2`, `claude-fable-5-1`, `claude-mythos-5-1`, `claude-fable-5`, `claude-mythos-5`, `claude-mythos-preview`
- `claude-opus-5-6`, `claude-opus-5-5`, `claude-opus-5`, `claude-sonnet-5-6`, `claude-sonnet-5-5`, `claude-sonnet-5`, `claude-haiku-5-5`
- `claude-haiku-4-5-20251001`, `claude-opus-4-8`, `claude-opus-4-7`, `claude-opus-4-6`, `claude-sonnet-4-6`, `claude-opus-4-5-20251101`

**Stored transcripts.** A session (a running agent instance) is a stateful resource, and its transcript stays until you delete it. Decide when old sessions get removed. Managed Agents does not qualify for Zero Data Retention (ZDR), apart from self-hosted Managed Agents under Legacy ZDR.